**Q: Quickest way to count tokens from the command line, no SDK?**

Use curl to POST a JSON body to the Claude API's beta token counting endpoint, `/v1/messages/count_tokens`. The body contains `messages` and `model`, and you can add optional fields such as `system`, `thinking` and `tools`. This call counts a one-message request for `claude-opus-5-5` with adaptive thinking:

```bash
curl https://api.anthropic.com/v1/messages/count_tokens \
    -H 'Content-Type: application/json' \
    -H 'anthropic-version: 2026-10-21' \
    -H "Authorization: Bearer $ANTHROPIC_API_KEY" \
    -d '{
          "messages": [{"content": "Hello, world", "role": "user"}],
          "model": "claude-opus-5-5",
          "thinking": {"type": "adaptive"}
        }'
```

The API key travels as a bearer token in the `Authorization` header, read here from the `ANTHROPIC_API_KEY` environment variable. The total comes back in the response's `input_tokens` field, and no Message is created.